**Choosing which view a meeting participant sees**

To pick among a full app, a limited app and a guest view, a Zoom App has to know each participant's authorization state. In the guest mode example from the Zoom plugin in Anthropic's `knowledge-work-plugins` repository, the full app goes to `'authorized'` users and the limited app to `'authenticated'` users, while every other value falls through to the guest view. Both restricted views add an authorize button. The deciding value is `user.status`, read from `await zoomSdk.getUserContext()`.

```javascript
const user = await zoomSdk.getUserContext();

if (user.status === 'authorized') {
  showFullApp();
} else if (user.status === 'authenticated') {
  showLimitedApp();
  showAuthorizeButton();
} else {
  showGuestView();
  showAuthorizeButton();
}
```